The setup file for customer-owned storage on Amazon S3, a feature of Enterprise Frontier Safeguards (beta), creates your bucket's AWS resources and comes with the commands that run it. To get it, open **Connect storage** in the Claude Console, enter the bucket's details, and stop at **Create in AWS**. Save both the file and the commands, since the Claude Console doesn't show them after **Test setup**, the dialog's check of your setup, passes. If someone else runs the file in AWS, send them both and click **Test setup** when they've finished.